The Claude Managed Agents API has the base URL `https://api.anthropic.com/v1` and is called with this version header:

```
-H "anthropic-version: 2023-06-01"
```

Many examples also append `?beta=true` to the URL. There are two surfaces for using it. One is the `ant` CLI, installed with `brew install anthropics/tap/ant`, from a release binary, or through `go install`. The other is curl or an SDK, with SDKs available for Python, TypeScript, Java, Go, C#, Ruby and PHP.